The **Update required** dialog appears in Claude Desktop when a member of an organization with the HIPAA configuration (Claude Enterprise plans) is on a version older than the minimum. It tells the member to update Claude Desktop. Although the dialog's text names Code, members see it in Cowork too. What it offers depends on automatic updates: when they are on, the dialog has an **Update now** button.